**Color Blindness in Chart Design: The Data Analyst Plugin's Approach**

Anthropic's Data Analyst plugin, published in the GitHub repository anthropics/knowledge-work-plugins, includes a data-visualization skill. The skill is a set of written instructions that guide Claude when it builds charts with Python libraries such as matplotlib, seaborn and plotly. Its treatment of color blindness begins with a firm rule: never rely on color alone to distinguish data series. A data series is one group of plotted values, such as one line among several on a line chart.

When hue is not enough, the skill offers three other ways to tell series apart. Pattern fills mark bars or areas with a texture. Different line styles, namely solid, dashed and dotted, separate lines. Direct labels put each series' name on the chart itself.

Color still has a place, and the skill names a palette for it. Seaborn, imported as `sns`, supplies the colorblind-friendly palette the skill recommends:

```python
import seaborn as sns

sns.color_palette("colorblind")
```

The skill also recommends testing the chart with a colorblind simulator, and it gives Coblis and Sim Daltonism as examples of such tools.

The general accessibility guidance in the same skill covers related concerns. Data elements need sufficient contrast against the background. Information should not be conveyed only through spatial position, so labels are added. The skill also asks Claude to consider printing with the question "does the chart work in black and white?" A printed grayscale chart removes color entirely, so the patterns, line styles and labels added for colorblind readers are what keep its series distinct.